Rate limits apply to prompt cache keep-alive requests, the `max_tokens: 0` calls on an unchanged prefix that keep a 5-minute cache warm. Anthropic saw this on August 26, 2026, while testing Claude Fable 5.1 with 45-minute pauses. Three sessions sent each keep-alive a single time, lost some to rate-limit refusals, and were left out of the mean. The reported cost of $0.71 USD per 5-issue session came from six other sessions, which sent any refused keep-alive again within two seconds.